`Foundry\Client` is the class in the Anthropic PHP SDK that calls Claude on Microsoft Foundry. Two rules govern its creation. Its constructor is private, so instances come from the `fromEnvironment` factory method. It also requires a `baseUrl` or a `resource`. Here it is given a base URL:

```php
use Anthropic\Foundry;

$client = Foundry\Client::fromEnvironment(
    baseUrl: 'https://<resource>.services.ai.azure.com/anthropic/v1',
);
```

The key is read from `ANTHROPIC_FOUNDRY_API_KEY`.